Resolution rates of 80-90% for automated customer support, paired with customer satisfaction outcomes reaching as high as 98%, are figures that Anthropic reported in one of its customer case studies. The 98% number is the top of the reported satisfaction outcomes. Both results came from a support platform for financial institutions powered largely by Claude, built by the European company Gradient Labs.